**Q: I'm sketching a small meeting client on the Zoom Meeting SDK and need the basics: camera, mic, screen share. Where do those live, and am I tied to Windows?**

Three controllers cover them, and the Zoom plugin's singleton hierarchy guide for the Windows Meeting SDK (anthropics/knowledge-work-plugins) lists all three as cross-platform. A controller is a singleton, fetched from the meeting service, that groups one feature area.

`IMeetingVideoController`, from `GetMeetingVideoController()`, handles video on/off, spotlight, pin and virtual background. `IMeetingAudioController`, from `GetMeetingAudioController()`, handles mute/unmute, VoIP and audio device selection. `IMeetingShareController`, from `GetMeetingShareController()`, handles screen and app sharing plus share settings.

Two helpers beneath the video controller, `ISetVideoOrderHelper` and `ICameraController`, are marked as Windows.